**Q: I've been going through the tool list for Nutrient PDF Editor, and I count just two tools for fillable forms. Am I missing any?**

You have counted correctly. Of the 16 tools that the Nutrient PDF Editor plugin provides, two are for PDF forms:

- `read_form_fields`
- `update_form_field_values`

As the names indicate, the first reads a form's fields and the second updates the values in them. Filling forms is one of the tasks that the plugin's Claude marketplace listing names, alongside viewing, annotating, highlighting, redacting and reviewing PDFs. The listing also says that every edit saves straight back to the file on the user's machine, without the user leaving the chat.